**`gcloud auth application-default print-access-token` with Send Events**

The command `gcloud auth application-default print-access-token` supplies the credential in Anthropic's curl example of Send Events, the beta Claude Managed Agents endpoint, on Google Cloud (Anthropic managed). The shell runs the command inside `$( )` and places the Google access token it prints after `Bearer`. An Anthropic API key is not used in that request.

```bash
-H "Authorization: Bearer $(gcloud auth application-default print-access-token)"
```